The engineering lead at a manufacturing firm plans to let plant managers ask Claude about maintenance records held on an internal server. She has the Claude Enterprise plan and a working Model Context Protocol (MCP) server, but she cannot find where to begin connecting it to claude.ai.

What she needs is access to MCP tunnels, which let a private MCP server act as a custom connector. Asking the firm's Anthropic account team is the sole route. The request should include the organization ID, which appears under **Organization settings > Organization and access** (`https://claude.ai/admin-settings/organization`).

Once the organization has access, **Tunnels** appears in **Organization settings** for Owners. An Owner here means a member holding either the Owner role or the Primary Owner role, so she should ask one of those people to check for the page.